Claude is presented by Anthropic as a way for governments to retire technical debt. Anthropic says Claude can read legacy codebases, document them, and rewrite them in modern languages. The intended result is that stalled modernization moves again and budgets shift from maintenance to new outcomes. Behind the pitch is Anthropic's statement that most government IT spending goes toward keeping old systems running.